**Which jobs gain from working things out first**

A developer at an online bike shop has two jobs for Claude. One tags incoming emails with a short label such as "returns." The other checks whether a set of parts adds up to a working build within a customer's budget. He wants to know where extra reasoning pays off.

Thinking on the Claude API is the work that Claude does before it answers. It helps most when the answer depends on steps, as in math, coding, analysis, and agent work. A lookup or a short label gains little, and Claude thinks little about those.

The parts check involves analysis and arithmetic across several steps, so it is the job where thinking should matter. The email tagger produces a short label, so he should expect little thinking there and little improvement from it.